**Removal passes: what runs in them**

Removal passes in a measured latency search on a Claude API workload are the same passes that run the result under examination; a pass runs several configurations over the same eval tasks, interleaved, with the baseline included. Besides the result minus each kept change, these passes hold the result plus, one time each, every change left out of the combinations and every change that hasn't yet met the eval. An addition that helps becomes part of the result. The check then repeats on the new result, once only.